**Q:** I recall a Sourcegraph engineer saying Claude 3 wrote code that was ready to ship without hand-fixing. Is that a fair memory?

**A:** It is. Philipp Spiess, a software engineer at Sourcegraph, the company behind the Cody AI coding assistant, said: "Claude 3 models excel at following instructions, generating production-ready code without requiring manual intervention or code snippets." He went on to say, "We're confident that it effectively meets developers' needs and propels their projects forward." Both remarks appear in Anthropic's case study on Sourcegraph, and they are Spiess's own assessment of the Claude 3 family: Haiku, Sonnet and Opus.